After an admin at an Enterprise-plan company trimmed the list of models staff could use, complaints arrived. Claude in Slack still did ordinary channel work but declined whenever someone asked it to check their own calendar or email, even in threads running on a different model.

The likely cause is that Claude Opus 5 was turned off. Claude Tag runs its checks on tasks that use personal connectors, the tools on a member's own claude.ai account, on Claude Opus 5. On the Enterprise plan, with Claude Opus 5 turned off for the organization, Claude declines tasks that need those connectors whichever model the thread runs on. Other channel work continues.

An Owner or Admin fixes this by opening the organization's **Models** page at `claude.ai/admin-settings/models` and turning Claude Opus 5 on under **Model access**, then keeping it on.